A purchasing assistant at a restaurant group needs prices for commercial ovens. His first idea is to let Claude roam any website it can find, including resellers he has never heard of, so the comparison is as wide as possible.

On his company's Team plan, as on Enterprise plans, Cowork can open websites in a browser built into the desktop app or in a member's own Chrome. That internet access is part of what gives Cowork unique risks, including prompt injection attacks, where outside content carries instructions aimed at Claude. Model training and content classifiers are in place, but the risk is non-zero, so Cowork users should limit Claude's browser and web access to trusted sources.

He narrows the job to the supplier sites he already trusts. Network egress permissions won't do this for him, because they don't apply to web fetch, web search, or Claude in Chrome.